A job that unpacks 12 GB of archives will not fit, and neither will one that needs to hold 9 GB in memory, when the agent works on Anthropic-managed infrastructure. The ceilings there are 10 GB of disk and 8 GB of memory. Network access is a separate matter chosen per environment, in one of two modes named `limited` and `unrestricted`. These values define the cloud sandbox in the beta Claude Managed Agents feature and hold for `cloud` environments only.